**`"error"` and `"drop_block"` agree on model changes**

`"error"` and `"drop_block"`, the modes of `prefix_mismatch_behavior` in Claude API preserved thinking, give the same status when a conversation with replayed `thinking` blocks changes model. As of 2026-09-03, each of these returns 200 in either mode:

- an upgrade, from an older model to a newer one
- a downgrade, from a newer model to an older one
- a round trip, away to another model and back
- a downgrade combined with an edit to the history

A 200 does not show that the earlier reasoning was used.